How long a Model Context Protocol (MCP) server keeps stored state for an unanswered request to the user is a trade-off. Keeping it longer suits slow responders at a higher storage cost, and deleting it sooner saves money while limiting the response window. That garbage collection dilemma, along with the need for distributed locking or consensus protocols in horizontally scaled deployments, belongs to the shared persistent storage layer approach, as analyzed in proposal SEP-2322 (Multi Round-Trip Requests, created 2026-02-03).